# Configuration review: export, import, and artifacts in Claude Desktop on 3P

An administrator of Claude Desktop on third-party (3P) proposed these values. The goal is to let users export and import their data, but not to move slide decks.

| Setting | Proposed value |
|---|---|
| `enabled` (under `claudeAiImport`) | off |
| `exportEnabled` (under `claudeAiImport`) | on |
| `artifactsEnabled` | `true` |
| `artifactsSlidesEnabled` | not set |

**1. Export won't work.** `exportEnabled` depends on `enabled`. With both on, users can save a zip file anywhere they can save files. The file is unencrypted, and passwords or API keys written in the content are copied unchanged.

**2. Decks would still import.** With `artifactsEnabled` at `true`, a confirmed import puts designs and decks under **Artifacts**. Leaving out `artifactsSlidesEnabled` doesn't stop decks, so set it to `false`. The matching key for designs is `artifactsDesignEnabled`. One further condition applies: while tasks are off, designs and decks import only if Chat is on or users can run Code sessions on the device.

**3. Decks would still export.** Exports include designs and decks even while `artifactsEnabled`, `artifactsDesignEnabled`, or `artifactsSlidesEnabled` is off. Each one brings the files of up to five saves, its uploads (possibly with content that the user has since removed), and its own database, where its scripts can store data. Comments aren't included.

**4. Updates widen both settings.** Apps before 4.23118.0 export only sessions, their output files, and project names. A setting that is already on covers the other data as soon as an app reaches 4.23118.0 or later, and designs and decks at 18.19841.0 or later. To stop imports or exports, turn off the matching setting.